**Can I have just one of my custom Claude iPhone widgets refresh as I travel around?**

It can follow your movement, but the setting isn't limited to a single widget. Turn on Update when you move, and iOS asks to always allow location. Turning it on applies to all of your location widgets, and it allows the widget to access your location in the background. You can change this permission at any time in iOS Settings. Custom widgets, which you ask Claude to make in a chat in Claude for iOS, are in beta on the Pro, Max, and Ultra plans.